A link to a prefilled PR creation page is what Claude supplies once it has committed its work to a branch on GitHub. The commits hold the changes, and the linked page comes with the pull request form already filled in. This commit-then-link method is how pull requests are prepared in Claude Code Action, the action Anthropic publishes at anthropics/claude-code-action.